**I figured every outside service gets a Bundle credential via the Claude Tag API, including GitHub and our OAuth app. Right?**

No. Credentials added through the Claude Tag API (beta, Claude Enterprise only) suit services that take an API key, a password, or a private key. A Claude Tag Bundle, which gives Claude access to outside services from Slack, handles the other cases differently:

- **OAuth sign-in, client secret, or another method:** add a connector to the Bundle in claude.ai.
- **No credential required:** allow the service's host.
- **GitHub:** add repositories to the Bundle.

So your GitHub access comes from adding repositories, and an app that depends on an OAuth sign-in or client secret gets a connector created in claude.ai.